`tool_actions` is a map in each Claude Code Usage Report record, and its keys are tool types. It breaks down how often the user accepted or rejected tool action proposals. The example response of the beta Claude API endpoint `GET /v1/organizations/usage_report/claude_code` shows four keys: `edit_tool`, `multi_edit_tool`, `notebook_edit_tool` and `write_tool`.

```json
"tool_actions": {
  "edit_tool": {"accepted": 25, "rejected": 3},
  "multi_edit_tool": {"accepted": 12, "rejected": 1},
  "notebook_edit_tool": {"accepted": 5, "rejected": 2},
  "write_tool": {"accepted": 8, "rejected": 0}
}
```